After getting traces working for a ferry operator's passenger chatbot, its engineer is asked to do "the same thing" for everything else: the developers' Claude Code usage, a timetable agent built on the Agent SDK, and the office staff's use of Cowork.

The chatbot's setup is OpenTelemetry tracing for the Claude API and the Anthropic SDK, which covers Messages API requests, tool uses, and Managed Agents sessions. The other three products each have their own monitoring guide:

- Claude Code: [Claude Code monitoring](https://code.claude.com/docs/en/monitoring-usage)
- Agent SDK: [Agent SDK observability](https://code.claude.com/docs/en/agent-sdk/observability)
- Cowork: [Cowork activity monitoring](https://support.claude.com/en/articles/14477985-monitor-claude-cowork-activity-with-opentelemetry)

The engineer follows the guide that matches each product. The Agent SDK has a name similar to the Anthropic SDK, but the timetable agent belongs under Agent SDK observability.